`/claude-api build-eval`, the `claude-api` skill's command for building an eval of a Claude-powered app, accepts an optional argument. Claude reads that argument as the user's answer to the first interview question, which asks what use case or feature they want to measure. Claude then confirms the answer with the user instead of asking from scratch. For example, this invocation names the summarizer as the flow to evaluate:

```
/claude-api build-eval the meeting notes summarizer
```